A newly hired quality engineer is about to report his first rejected lot and asks what he will receive besides the report itself. The `ncr-writeup` skill of the Claude for Manufacturing plugin produces the nonconformance report (NCR) together with these outputs:

- A containment plan, with actions by location, ordered by urgency and owners left blank.
- A recurrence finding, which gives prior related records and whether the previous fix held.
- A draft escape notification to the customer, when applicable.
- A structured NCR in exactly the shape that the `root-cause-capa` skill consumes, with no transformation between.
- The register row, keyed `<site>_<ncr_ref>`, shown in the reply's summary table on every run, whether stored or not.
- The site's Quality Register, its list of NCRs run through the plugin, updated in place.